An instructional coach running a workshop wants a side-by-side example showing colleagues how a note written for a teacher differs from a description of a test. Anthropic's `k12-check-for-understanding` skill, in the `anthropics/k12-teacher-skills` repository, includes such a pair to show Claude how to write the prose in its teacher guide.

The teacher's note reads: "Students can locate a non-unit fraction on a number line by counting the total number of equal parts (denominator)…". Students are its subject, and the plain phrase "total number of equal parts" leads, with the technical term "denominator" in parentheses after it.

The counterexample reads: "Reveal whether a student can coordinate both parts of locating…". The skill says this one describes the design of the check. The guide's prose fields are meant to follow the first pattern, because they are teacher notes and not assessment specs.